A module named `node.ts` is where code that references a Node builtin lives in the Anthropic TypeScript SDK. The package.json `browser` field swaps it for a shim, and eslint enforces the arrangement. The repository's `CLAUDE.md` gives the reason: the SDK runs on Node, Deno, Bun, edge runtimes, and in browsers, and bundlers follow every statically resolvable import, including a lazy one:

```ts
import('./relative/path')
```

A `node:` builtin in the resulting chunk fails a browser build. An `import type` of a builtin is fine anywhere, because types are erased.